A veterinary scheduling startup counts the places its Claude secret has been pasted: three laptops, a CI pipeline, and a prototype iPhone app. Replacing it means visiting all five, and Ravi usually misses one.

Claude Platform has three methods that remove the key from those places. Each gives code a short-lived access token for one workspace in the organization, leaving nothing to create, copy, or rotate:

- **CLI sign-in** for developers' own computers, through `ant auth login`.
- **Workload Identity Federation** for CI, servers, or clusters that have an identity provider, a service that issues the workload a signed token saying what it is.
- **App Attest** for iOS and macOS apps, reaching Messages and token counting.

Ravi maps the laptops, pipeline, and app to those three in order. He also unsets `ANTHROPIC_API_KEY`, because the SDK and CLI use it ahead of a CLI sign-in or Workload Identity Federation.